**What content gives an Agent Skill the most value?**

**Q:** If I only have time to write one part of my Agent Skill really well, what should it be?

**A:** For many skills, the highest-value content is a gotchas section. Gotchas are environment-specific facts that defy reasonable assumptions, so the agent will get them wrong unless someone tells it otherwise.

Each entry should be a concrete correction to such a mistake. General advice like "handle errors appropriately" doesn't qualify. A statement that the `/health` endpoint returns 200 even when the database connection is down does qualify, because it overturns a sensible assumption about one particular system. Not every skill needs this pattern, so use it where it fits your task.